A finance student building her first peer set finds that the slowest grower carries the richest valuation and the largest firm has the thinnest margins. She asks whether those patterns are normal. Two sanity checks in the comps-analysis skill of Anthropic's financial-services repository speak to this. The growth-multiple correlation holds that higher growth usually means higher valuation multiples. The size-efficiency trade-off holds that larger companies often have better margins, because of scale benefits. The skill words both as tendencies, using "usually" and "often", so her results are not impossible. They do run against what the skill expects in a comparable company analysis, which gives her reason to recheck the growth, multiple and margin figures for those two companies.